**Design note: triaging two Claude API workloads before latency work**

*Context.* Our service calls the Claude API from two places. One is an overnight job that labels stored records, and nobody waits for its output. The other is an interactive agent loop, where users watch for replies and prompt caching seems to have no effect. Both were filed as "slow". This note sorts them using the subcommands of the `/claude-api` skill.

*Overnight job: out of scope for latency.* Cutting the wait has no audience when no one is waiting. We are moving this job to a different track: the `cost-optimize` subcommand, plus a look at Batch Processing.

*Agent loop: diagnose caching first.* The review of the loop covers two points. One is whether the requests set a cache breakpoint, the marker that prompt caching relies on. The other is whether any code edits, trims or reorders earlier messages, `system` or `tools` between calls. The reviewer reports the result either way. If such code exists, the report names its location, and the follow-up is `/claude-api preserved-thinking-migration`, the subcommand intended for loops that alter those parts between calls.

*Agent loop: wording later.* We haven't settled the model or the effort level, so `/claude-api hillclimb` is premature. Once both are fixed, we can run it with the goal "Cut latency" to try prompt wordings against our eval, the test that scores output quality. Hillclimb needs that eval to be runnable. If ours isn't, `/claude-api build-eval` comes before it.